Over 80% of a system prompt was removed in one of Anthropic's own products, for its more advanced models. Some of those cuts came from progressive disclosure, where skills and tools appear to the agent as short descriptions and are fully loaded only on need, rather than sitting in one long prompt. The product was Claude Code, and Anthropic gave the number in "Building agents: When to fold subagents into your main agent loop," published October 22, 2026.